Aisha edits videos for a home-fitness coach. One twenty-minute workout underperformed, and she wants to know at what point people stopped watching. The coach also keeps asking how rival trainers on YouTube are doing.

Windsor.ai for YouTube & Video, a plugin in the Claude marketplace made by Windsor.ai, covers both requests. It can show the retention curve of a video, which traces how much of the audience stays as the video plays, so Aisha can look for where viewers drop away in that workout. It can also compare competitor YouTube channels, under two conditions: the channels are public, and the user follows them. Aisha would follow the rival trainers' public channels in Windsor.ai so that they can be part of the comparison. The plugin is read-only, so it reports on these channels without changing them.